**Q: I've got several MCP servers set up in Claude Code, but when I made a cloud routine with `/schedule` it said "No MCP connectors". Did I misconfigure something?**

The message reflects a product limit: MCP (Model Context Protocol) servers configured in Claude Code can't be attached to cloud routines. The bare "No MCP connectors" message didn't say so. Claude Code 2.1.251 (August 28, 2026) improved `/schedule` to explain the limit instead of showing that short message. The improvement changed the explanation only, so updating gives you clearer wording and did not, in that release, make those servers attachable.